The timeline in a theater company's admin tool has a three-week hole in the middle, although the stage crew remembers adjusting Claude's Slack settings during those weeks. The developer suspects a paging bug in his importer.

Before debugging, he should ask whether the organization's Compliance API was off at that time. The Activity Feed records a Claude Tag change only while the Compliance API is on. A change made while it is off leaves no event, and neither does a change made before it was first turned on.

If the hole matches an off period, the importer is fine and there are no events to fetch. For complete history from now on, the Compliance API has to stay on whenever Claude Tag is edited, in claude.ai or with the Claude Tag API (beta, Claude Enterprise organizations only).